**Decision guide: should Claude do your classification?**

A team that must sort text into categories can use a traditional machine learning system or a large language model (LLM) such as Claude. The Claude Cookbook guide "Classification with Claude" (May 19, 2024), which classifies insurance support tickets in Python with `claude-haiku-5-5`, makes the case for an LLM in several situations.

**Are the business rules complex?** Intricate requirements are an area where traditional systems have faced challenges and where, according to the guide, LLMs have shown remarkable success.

**Is the training data scarce or poor?** Limited or low-quality data is the other case in which the guide favors an LLM.

**Must people understand each decision?** An LLM can state, in natural language, an explanation and justification for the label that it chose. That ability makes the process more interpretable and transparent.

**Do you have a small set of labeled examples?** Put them to work through retrieval-augmented generation (RAG). Store embeddings of the labeled training data in a vector database, run a similarity search for each incoming query, and pass the most relevant examples to Claude. The guide uses this extra context to improve accuracy.

**Can you try it today?** Following the guide takes Python 3.11+ with basic familiarity, an understanding of classification problems, and an Anthropic API key. The lack of a VoyageAI API key is no obstacle. That key is optional, since the embeddings come pre-computed.